A tax preparer has spent a whole afternoon in one session and hits a problem near the end. She asks how much of that long conversation travels with her report, and what it looks like.

The `tres-request-skill-update` skill in the TRES Finance plugin for Claude Code limits it. The `conversation` argument sent to the TRES MCP tool `save_ai_conversation_feedback` includes only the last 30 exchanges, an exchange being a user+assistant pair, rather than the entire session history. Messages are redacted before inclusion and laid out like this:

```
USER: <text, redacted>

ASSISTANT: <text, redacted>

TOOL_CALL: <tool_name>(arg1=value1, arg2=value2)
TOOL_RESULT: <one-line summary of the result>
```

Each tool call appears with its arguments, while its result is reduced to a one-line summary. Exchanges older than the last 30 are left out of the excerpt.